Grace, a QA tester, opens Windows PowerShell 5.1 on her test machine and runs the Claude Code installer. It fails with `Could not create SSL/TLS secure channel`, meaning the TLS handshake that sets up an encrypted connection didn't complete.

In Windows PowerShell 5.1, one fix is to switch on TLS 1.2 before installing. She enters this line first:

```powershell
[Net.ServicePointManager]::SecurityProtocol = [Net.SecurityProtocolType]::Tls12
```

Next comes the installer, which she must run in that same window and not in a newly opened one:

```powershell
irm https://claude.ai/install.ps1 | iex
```

Should the Claude Code install still fail on TLS after this, the next thing for Grace to check is proxy or firewall interference, since a corporate proxy that performs TLS inspection can cause the same errors.